**Fetching an execution record with AWS credentials**

Samuel's team at a freight broker uses Claude Platform on AWS. He copied a colleague's command for reading one agent execution record, but it points at `api.anthropic.com` with a bearer API key, and what Samuel holds is a set of AWS credentials.

The beta Get Deployment Run endpoint for Managed Agents has an AWS form. It retrieves a deployment run, the record of a single deployment execution, using SigV4 request signing and a workspace header:

```bash
curl https://aws-external-anthropic.$AWS_REGION.api.aws/v1/deployment_runs/$DEPLOYMENT_RUN_ID \
    -H 'anthropic-version: 2026-10-21' \
    -H 'anthropic-beta: managed-agents-2026-04-01' \
    --aws-sigv4 "aws:amz:$AWS_REGION:aws-external-anthropic" \
    --user "$AWS_ACCESS_KEY_ID:$AWS_SECRET_ACCESS_KEY" \
    -H "x-amz-security-token: $AWS_SESSION_TOKEN" \
    -H "anthropic-workspace-id: $ANTHROPIC_AWS_WORKSPACE_ID"
```

The region appears twice, in the hostname and in the `--aws-sigv4` string. The access key and secret go in `--user`, the session token goes in `x-amz-security-token`, and the workspace goes in `anthropic-workspace-id`.